**Worked example: working out who paid from cost rows**

A company runs an app with Linked billing (Claude Platform OAuth, beta), where a linked customer's Claude organization can be billed for requests that name the customer's user profile. An engineer calls the cost endpoint of the Usage and Cost Analytics API, grouped by `user_profile_id` alone with no `time_bucket_width`, and wants to know who paid for each row.

No field states the payer, and no filter selects by payer. The engineer has to compare two fields. `list_amount` is a request's list price whoever pays. `amount` is the request's cost when the company pays, which is the same measure as **Your spend** on the Console's User profiles page. When the customer pays, `amount` is 0.

Three rows come back:

- **Profile A: `amount` is 0, `list_amount` is above 0.** This pattern usually means that the customer paid for all of the row's usage. The engineer labels it "probably customer-paid", because the pattern is the usual meaning and not a guarantee.
- **Profile B: `amount` is above 0.** Customer-paid requests add 0 to this field, so the company paid for at least some of these requests. The row can still include customer-paid requests, since the API counts both kinds, as the Console does.
- **`user_profile_id` is null.** This row belongs to no profile. It holds usage that named none, plus usage metered outside requests, such as code execution container time.

A fourth customer made no requests during the range, and the result has no row for that profile.